**Q: I keep editing `hooks.json` and restarting whenever I want to switch a plugin hook off for a while. Is there a less tedious way?**

The plugin-settings skill in Anthropic's plugin-dev toolkit for Claude Code has a pattern for this, called "Temporarily Active Hooks". Its use case is enabling or disabling hooks without editing `hooks.json`, which requires a restart. The hook script consults a `.local.md` settings file and exits early if the file is missing or its `enabled` flag is not `true`:

```bash
#!/bin/bash
STATE_FILE=".claude/security-scan.local.md"

if [[ ! -f "$STATE_FILE" ]]; then
  exit 0
fi

FRONTMATTER=$(sed -n '/^---$/,/^---$/{ /^---$/d; p; }' "$STATE_FILE")
ENABLED=$(echo "$FRONTMATTER" | grep '^enabled:' | sed 's/enabled: *//')

if [[ "$ENABLED" != "true" ]]; then
  exit 0  # Disabled
fi
```

The hook's own logic goes below these checks, so it runs only when the frontmatter says `enabled: true`.